Anyone looking for the rules that govern Anthropic's bug bounty is directed to hackerone.com/anthropic, Anthropic's program page on HackerOne. The pointer comes from SECURITY.md in the anthropics/anthropic-cli repository, the GitHub project for `ant`, the official Claude Platform command-line interface. That policy says the HackerOne page is where the Bug Bounty Program Guidelines are defined.